**I'm new to the Anthropic Terraform provider. When I list Claude Tag Slack channels and dig into the grid channel source, I expect to get IDs that begin with `slch_` and `slws_`. Is that what comes back?**

No. The `slack_grid_channel.slack` object under `items.sources` in the `anthropic_beta_claude_tag_slack_channels` data source holds Slack's own identifiers, in two read-only strings. `channel_id` is Slack's identifier for the channel and starts with `C` or `G`, such as `C0456EFGH`. `workspace_id` is Slack's identifier for the workspace the channel is in and starts with `T`, such as `T0123ABCD`. The `slch_` and `slws_` prefixes belong to other members of `items.sources`, which reports the settings level behind each setting: `slack_channel` and `slack_parent_channel` use `slch_`, and `slack_workspace` uses `slws_`. The provider is in public beta.